A personal trainer tracks her own health and coaches other people too. She has seen that her blood sugar data can reach Claude, and she asks what else is reachable, such as test results, messages, documents and the people she coaches.

The Levels connector, which brings Levels glucose, meal and lab data into Claude, provides further tools beyond its glucose, creation and deletion tools:

```
get_check_ins
get_insights
get_lab_results
get_lab_upload_link
get_log
get_message_thread
get_profile
get_program
list_clients
list_health_documents
```

The Levels listing in the Claude marketplace says that a user can see check-ins, app insights, lab results and biological age, meals and other Logs, their program and habits, health document summaries and coach message threads. Two limits matter to the trainer. Message threads are read only, and as a Coach she can read data for Clients who have consented but can never change a Client's data.